**Two awkward identity providers here: one is firewalled off from the internet, and for the other I want to name the key endpoint myself. Can Claude's federation handle either?**

Both are covered by the `jwks` field on a Workload Identity Federation (WIF) issuer, the `fdis_...` resource that registers an OIDC provider with your Claude organization. JWKS is the provider's set of signing keys.

For the provider that isn't reachable from the public internet, upload the key set in the request:

```json
{"type": "inline", "keys": [...]}
```

For the second one, point directly at its JWKS endpoint:

```json
{"type": "explicit_url", "url": "..."}
```

The third option, `{"type": "discovery"}`, is meant for providers that serve `/.well-known/openid-configuration` at the issuer URL. Send these Admin API requests with an `org:admin` OAuth token, since Admin API keys aren't accepted.